**The deprecated scope and customer access tokens**

Approval of only the deprecated scope leaves a Linked billing customer without an OAuth access token of their own. In the Claude Platform OAuth beta, a customer's access token is the credential that can bill only that customer, meant for code you don't fully control, such as an agent's sandbox or a single-tenant deployment. For such a customer, that per-customer credential doesn't exist.